Consider an agent created through the Claude Managed Agents API (beta) with an agent toolset, one MCP toolset, one custom tool, and no policy on any of them. Calls to the MCP server's tools wait for approval, and the other two kinds go unchecked. These are the default permission policies at work: `always_ask` for MCP toolsets, `always_allow` for the agent toolset and custom tools. Sent on Amazon Bedrock, the same agent toolset and MCP toolset would each get the server-evaluated `auto` policy, falling back to `always_ask` where `auto` isn't available.